**Setting a P1–P5 priority on a PagerDuty incident**

An incident body in the PagerDuty REST API refers to a priority by `id`, in an object of type `priority_reference`:

```
"priority":{"id","type":"priority_reference"}
```

That `id` is taken from the account's list of priority levels, P1 through P5, which `GET /priorities` returns. Tags are handled elsewhere: the ones on a user, team or escalation policy are read with `GET /{entity_type}/{id}/tags`, and account-wide tags live at `GET/POST /tags`. Anthropic's claude-tag-plugins repository covers both in its pagerduty-api skill.